The Channel Selection Guide, part of the campaign-plan skill in Anthropic's marketing plugin, rates three owned channels at medium effort or below. Blog/website is best for SEO (search engine optimization), thought leadership and education, is measured by traffic, time on page and conversions, and takes medium effort. Email is best for nurture, retention and announcements, is measured by open rate, CTR (click-through rate) and conversions, and takes low-medium effort. Organic social is best for awareness, community and brand building, is measured by engagement, reach and follower growth, and takes medium effort.